**Where does an outage get written down?**

At a small online shop, Marguerite handles support and is often first to hear that checkout is broken. She isn't sure where the engineers keep the record of an outage, or how she should start one.

If the team uses Anthropic's On-Call Kit (anthropics/oncall-kit), both answers belong in `STACK.md`, the file that maps each capability to the tool or place that provides it. The `incidents` row states where incident records live. The default is threads in the on-call channel, and the alternatives are per-incident channels, pager incidents or tickets. The Notes cell of that row records how a human opens an incident; the template's example is a "🔴 INC:" thread.

Marguerite should check the `incidents` row, go to the location listed under Bound to, and open the incident in the way the Notes cell describes.